**Q: Sonnet 5 to Sonnet 5.6, Messages API. What breaks, and does it cost more?**

Input and output prices are the same for Claude Sonnet 5 (`claude-sonnet-5`) and Claude Sonnet 5.6 (`claude-sonnet-5-6`). The biggest changes are in what requests the newer model accepts:

* Thinking, the model's reasoning before it answers, can't be disabled on Claude Sonnet 5.6.
* Forced tool use returns errors. That means a tool choice of `any` or `tool`; use `auto` or `none`.
* Edits to earlier turns return errors. When you send thinking blocks back, leave everything before them unchanged.

Default effort also drops from `high` to `medium`. Effort is the request parameter that controls how much Claude Sonnet 5.6 thinks, and you set it through `output_config.effort`.